A developer running a recipe assistant on the Claude API finds that replies take too long. She remembers advice that limiting output reduces latency, so she plans to keep lowering `max_tokens` until the replies feel quick.

That misuses the parameter. `max_tokens` is a stop: the API enforces it on a single response, and the model cannot see it. Because the model has no view of the number, it cannot pace a recipe to fit, and a stop that fires costs the answer.

She should treat `max_tokens` as a backstop, even where latency advice suggests it as an output limit. That means setting it above what healthy replies need. Before settling on a value, she counts how many recorded tasks that cap would have ended and how many of those were answered correctly, then checks her eval.